**I allowed our repo in Claude Code's plugin marketplace allowlist, yet the marketplace registered with `ref: "main"` is rejected. It's the same repo, so what's the problem?**

The `strictKnownMarketplaces` allowlist compares more than the repository. For `github` and `git` entries, three things must each match or be missing on both sides: the `repo` or `url`, the `ref`, and the `path`. An entry with no `ref` therefore doesn't cover a source that has `ref: "main"`. Put the same `ref` in the entry:

```json
{ "source": "github", "repo": "your-org/approved-plugins", "ref": "main" }
```

Entries of type `url` work more simply. Claude Code matches them on the `url` value alone and doesn't compare `headers`.